A freelance translator has been giving Claude the same formatting instructions for every subtitle job and wants to package them as something reusable. She also wants a way to tell whether the package does its job once it exists, and to fix it later if it falls short. The Claude marketplace lists a plugin that covers all three needs: Skill Creator, found at claude.com/marketplace/plugins/skill-creator. Its listing describes it as a plugin to "Create new skills, improve existing skills, and measure skill performance." A skill is the reusable unit she has in mind, so she would use Skill Creator first to build one, later to revise it, and along the way to check how well it performs. To get it, she opens the Skill Creator page in the marketplace and selects "Add to Claude", which opens in a new tab.